`Worktree kept at` is the message Claude Code shows when it finds another session in the worktree you are exiting. A worktree is a separate working directory with its own files and branch. In this case the worktree and its branch stay on disk even if you chose removal. Follow what the message says. The case comes up on exit from an interactive session in a worktree that Claude created with git.